# Troubleshooting: Claude Code won't start because the version is too new

**Symptoms.** Claude Code exits at startup with a message to install an approved version through your organization's approved method, or local sessions in the Claude desktop app's Code tab don't start after the app updates.

**Cause.** Your organization's managed settings contain `requiredMaximumVersion`, a ceiling on the newest Claude Code version allowed to start, and the running version is above it. The key requires Claude Code v2.1.163 or later. This `managed-settings.json`, for instance, blocks anything newer than 2.1.345:

```json
{
  "requiredMaximumVersion": "2.1.345"
}
```

**Fix in the terminal.** Install an approved version by the method your organization uses. Being above the ceiling doesn't disable `claude update`, `claude install` or `claude doctor`, which stay available so that you can recover. They also stay available when the version is below a `requiredMinimumVersion` floor. On native and npm installs, background auto-updates and `claude update` respect the ceiling and skip any version above it.

**Why the desktop app is different.** The desktop app carries its own copy of Claude Code. An app update can leave that copy newer than the ceiling, and local Code tab sessions then fail to start.

**Prevention for the desktop app.** On macOS and Windows, turn off the desktop app's auto-updates so that its copy of Claude Code doesn't change. This has one exception: the Microsoft Store continues to update an install that came from the Store.